**Creating and editing polls for a Zoom meeting**

Creating polls in bulk is done with `POST /meetings/{meetingId}/batch_polls` (`createBatchPolls`), while creating a poll on `/meetings/{meetingId}/polls` uses `POST` (`meetingPollCreate`). A `GET` on that `/polls` path lists the meeting's polls (`meetingPolls`). Once a poll exists, it is addressed at `/meetings/{meetingId}/polls/{pollId}`: `GET` fetches it (`meetingPollGet`), `PUT` updates it (`meetingPollUpdate`) and `DELETE` removes it (`meetingPollDelete`). The Zoom Meetings API reference in the Zoom plugin for Claude, in anthropics/knowledge-work-plugins, groups these operations under the Polls tag.